`response.container.id` is the value to send back when continuing a Claude Messages API response that stopped with `pause_turn`, the stop reason for a server-tool loop that reached its iteration limit. If the paused response has a `container`, its ID goes in the `container` parameter of the next request. Leaving it out starts a new container, and files made earlier in the turn are lost. In Python, with `container_id` initially `None`:

```python
messages.append({"role": "assistant", "content": response.content})
if response.container:
    container_id = response.container.id

response = client.messages.create(
    model="claude-opus-5-6",
    max_tokens=4096,
    messages=messages,
    tools=tools,
    container=container_id,
)
```